Claude for Outlook, the add-in that brings Claude into Outlook, handles calendar work as well as mail. It finds meeting times across attendees and drafts invites into Outlook's native appointment form. It also prepares the user for their next meeting with a one-page brief of recent threads and attached documents. Free/busy lookups need a one-time approval to read the mailbox, which in some organizations only an administrator can give.